**Reading Claude Code plugin and auth state as JSON**

To find the `configDirectory` value, run Claude Code's auth status command with JSON output; to see `errorDetails`/`noteDetails` per plugin, check the rows of the JSON plugin list. Both fields date from Claude Code 2.1.268.

```bash
claude auth status --json
claude plugin list --json
```

Commands that change plugins can return JSON too as of that version: the `install`, `uninstall`, `update`, `enable` and `disable` subcommands of `claude plugin` all accept `--json`.